**Identifying an agent for namespacing and invocation**

To be namespaced and invoked, an agent in a Claude Code plugin needs an identifier. The plugin-dev agent-development skill limits that identifier to between 3 and 50 characters, drawn from lowercase letters, numbers and hyphens only. Its first and last characters must be alphanumeric, so a hyphen can appear only inside it. The identifier goes in the required frontmatter field `name`, as in this valid example:

```yaml
name: code-reviewer
```